**What kinds of tampering would actually make my verification fail?**

*I'd like concrete cases for the Access Transparency log, not just "it's tamper-evident."*

Checking against a checkpoint you hold (a signed commitment to the log's entries) fails in these cases:

- A committed event is later deleted from the log.
- A committed event is later rewritten in the log.
- You are served a different history from the one you were served before.

Backdating is ruled out as well, because new entries can only be appended and no event can be inserted into history you have already verified. For an individual event, the transparency log (beta) proves that its leaf fields, the ones serialized into its log entry, match what Anthropic committed byte for byte.